Not every email matches a handoff category in Anthropic's Small Business plugin. A message might be neither vendor paperwork for `ap-processor`, nor a new inquiry for `speed-to-lead`, nor a reply about an overdue invoice for `invoice-chase`, nor an attached agreement for `contract-review`. Such a message is not passed to another skill. It receives normal triage in the place where it arrived, the inbox-manager skill.